`tool_reference_unresolved` appears in `error.details.error_code` of a 400 error on the Claude API. It means that a `tool_addition` or `tool_removal` block, used in the Messages API's beta mid-conversation tool changes to offer or withdraw a tool, referenced a name that `tools` does not declare. A `tool_removal` for `get_weather` triggers it, for instance, when no `get_weather` entry exists in `tools`. Changes by reference therefore start from a full tool set declared up front and left unchanged. The 400 status is the general result of an undeclared name, while this error code is stated for the Claude API specifically.